The `k12-lesson-differentiation` skill, kept in the GitHub repository anthropics/k12-teacher-skills, tells Claude to set a height on every row someone writes in when it lays out printable pages. A student's cell gets about an inch and a half, and up to two inches for the youngest students. The skill gives a reason: "A row left to size itself around empty cells collapses to almost nothing."